**A 400 error after turning off inline agents**

A 400 response to a Claude Managed Agents (beta) request can mean that a `subagents` or `workflows` setting has unsaved, inline agents switched off and no listed agent either. Lists start empty, so this fragment of a `multiagent_20261001` block (a type unavailable on Amazon Bedrock) fails when creating an agent:

```json
"subagents": {
  "type": "enabled",
  "inline_agents": { "type": "disabled" }
}
```

For updates, what gets validated is the resulting configuration. The fix is one or more entries in that setting's own `predefined_agents`.